**One tool that finds the others**

Hundreds of tool definitions can stay out of Claude's initial context if Claude has a way to ask for the capabilities that it needs. A developer supplies just one tool at the outset, and its purpose is to return relevant tools when they are wanted. The library becomes something to discover, not something to load in full. That single tool is called `tool_search`, and the pattern is semantic tool search, shown in Python in the Claude Cookbook recipe "Tool search with embeddings".